**Q: `initial_events` on an Anthropic Terraform deployment: what kinds are there?**

Three. In the `anthropic_beta_deployment` resource, `initial_events` is the required list of events sent to each session immediately after creation, with at least 1 and at most 50 entries. Its schema offers three optional event attributes:

- `system_message` carries text-only system content blocks to append.
- `user_define_outcome` describes what the agent should produce and how to grade the result.
- `user_message` holds an array of content blocks for a user message.

A list with a single user message looks like this:

```terraform
initial_events = [
  {
    user_message = {
      content = [
        {
          text = { text = "Compile yesterday's orders into report.md." }
        },
      ]
    }
  },
]
```